# How to roll out an agent change to sessions that are mid-workflow

You have a new agent configuration and some Claude Managed Agents sessions (beta) still have workflow runs open. A workflow run is one execution of a program that the agent wrote to direct other agents in session threads. "Open" includes paused runs.

1. **Update the underlying agent.** This is accepted even while runs are open. It doesn't alter those sessions, because each keeps its own copy of the agent.
2. **Choose per session: update it or retire it.** Either way, close the runs first. Send a `user.message` asking the agent to stop them, or wait until each has its `workflow_run.status_ended`. Waiting on a paused run can be slow, since it ends unprompted only when its lifetime passes.
3. **To update,** change the session's `agent` after the last run has ended. Any earlier, the response is 400 with `error.details.error_code: "workflow_run_open"`. Don't bundle fields such as `budget` into an early attempt, because the whole request is rejected along with `agent`.
4. **To retire,** archive or delete the session once the runs have ended and the session is `idle`. Sent with a run still open, the request might return 400, possibly with `"workflow_run_open"`, regardless of session status. It might also go through, so the error is no safety net for unfinished work.

**Leave run threads alone.** Archiving a run's threads by hand doesn't clear the way. While the run is open, running or idle, that request returns 400 with the same error code unless the server has already archived the thread. The server handles archiving of a run's threads, so your rollout script needs no step for it.